**Q: Hooking Claude up to third-party tools. Must I write a schema for each one?**

Not if you connect through an MCP server. On the Claude Platform, MCP servers connect Claude to third-party tools without the developer having to write a tool schema. They are one way to extend an agent beyond your own code. They differ from Anthropic's built-in tools (web search, code execution and web fetch), which run on Anthropic's infrastructure, and from Skills, which package a procedure for reuse across calls. The Claude Academy course Claude Platform 101 covers MCP servers in its middle part.